**One Pattern for Every Feature: The Zoom Windows Meeting SDK Architecture**

Anthropic's knowledge-work-plugins repository on GitHub contains a Zoom plugin under `partner-built/zoom-plugin`. Among its materials is a concept guide for the Zoom Windows Meeting SDK titled "SDK Architecture Pattern: The Universal Implementation Formula". The guide's central claim is that the SDK applies one consistent architectural pattern to every feature. A developer who has learned that pattern, it says, can implement any feature just by reading the `.h` header files.

The pattern has three steps. First, the developer gets the controller or helper for the feature, which the guide labels the singleton pattern. Second, the developer implements the feature's event listener interface, which it labels the observer pattern. Third, the developer registers that listener and calls the controller's methods.

Above the controllers sit two top-level singleton services, both created through global functions. `IAuthService` is the authentication service, covering JWT and user login. `IMeetingService` is the meeting service, used to join, leave and access features.

```cpp
IAuthService* authService;
CreateAuthService(&authService);

IMeetingService* meetingService;
CreateMeetingService(&meetingService);
```

The meeting service is the gateway to the feature controllers. The guide describes 35+ of them as reachable through `IMeetingService`. It heads its numbered list of getter methods "35 controllers as of SDK v6.7.2", and the final entry of that list notes that more will come in future versions. The count is therefore tied to that SDK version, while the three-step pattern is what the guide presents as common to all features.